**Q: Writing a short internal brief on Claude Mythos 5 for my manager. What should the two or three key lines say?**

Start with what it is: Claude Mythos 5 came out on June 9, 2026, Anthropic describes it as its "most capable model for cybersecurity and biology research", and only verified organizations can use it. Then add the line people tend to miss: Mythos 5 has been succeeded. The current Mythos model is Claude Mythos 5.2. If your team already runs on `claude-mythos-5`, point your manager to the migration guide section on moving from Claude Mythos 5 to Claude Mythos 5.2, which lays out what changes: https://platform.claude.com/docs/en/models/fable-5-2/migration-guide#migrating-from-claude-mythos-5-to-claude-mythos-5-2